**Q: Max repo size for Claude Security?**

50 GB. Claude Security, the vulnerability scanning capability in beta for Enterprise plans, doesn't support repositories larger than that. A 30 GB repository falls within the limit, and a 60 GB repository is unsupported.

For a repository that is large but under the limit, such as a monorepo, set a folder scope on it so Claude doesn't scan the whole thing, and exclude the folders you don't need covered. Claude can still draw context from the rest of the codebase as needed.